**Searching the tool definition for an async switch**

Developers who look for a flag to set in `tools` won't find one, because the Claude API decides from the reply, not from the definition. Send this block as the first answer to a custom tool call:

```json
{ "type": "tool_result", "tool_use_id": "toolu_01", "content": "Started job 12. The tests are still running.", "status": "running" }
```

The `status` value makes it a running result, and the call is now async. Calls to anything other than a custom tool can't be handled this way. Every sibling call from that response still needs its answer in that one message. A model with support for async tools is required.